`IsError` on `BetaManagedAgentsUserCustomToolResultEventParams` marks a custom tool result as an error in the C# SDK for Claude Managed Agents (beta). It serves reconnects: when a waiting call's ID is already in the client's durable storage, the tool must not run again. The client either resends the stored output or sends an error result saying that the outcome is unknown, as below, where `call` is the waiting tool-use event.

```csharp
var result = new BetaManagedAgentsUserCustomToolResultEventParams
{
    CustomToolUseID = call.ID,
    Content = [new BetaManagedAgentsTextBlock { Text = $"The outcome of {call.Name} is unknown." }],
    IsError = true,
};
await client.Beta.Sessions.Events.Send(session.ID, new() { Events = [result] });
```